No token counting or special "summarize now" call appears in the TypeScript function below, because the Claude API decides on its own when the context has grown large enough. Each turn adds the user message, sends the same request to `claude-opus-5-6`, saves the whole response content and returns the text.

```typescript
const messages: Anthropic.Beta.BetaMessageParam[] = [];

async function chat(userMessage: string): Promise<string> {
  messages.push({ role: "user", content: userMessage });
  const response = await client.beta.messages.create({
    betas: ["compact-2026-01-12"],
    model: "claude-opus-5-6",
    max_tokens: 16000,
    messages,
    context_management: { edits: [{ type: "compact_20260112" }] },
  });
  messages.push({ role: "assistant", content: response.content });
  const textBlock = response.content.find(
    (b): b is Anthropic.Beta.BetaTextBlock => b.type === "text",
  );
  return textBlock?.text ?? "";
}

console.log(await chat("Help me build a Python web scraper"));
console.log(await chat("Add support for JavaScript-rendered pages"));
```

The beta feature at work is compaction (Fable / Mythos 5/5.1/5.2, Opus 4.6+, Sonnet 4.6+).